The Claude for Small Business plugin can be customized, and doing so tailors its skills to a particular business. After customization, /monday-brief leads with what matters most for that business. /close-month follows the user's category conventions and the flags they care about. With /plan-payroll, Claude knows the team and how each customer pays. These tailored behaviors come after the plugin has been customized.